**Q: Competitor monitoring with Bigdata.com in Claude. Possible?**

Competitor tracking is one of the uses that Bigdata.com's Claude marketplace listing advertises. It says users can follow competitors across three kinds of material, namely news, filings and sentiment, and do so "while the signal is still forming." The listing opens that pitch with the line "Know their move before the press release." This is the listing's own claim about timing: by watching rivals' news coverage, filings and sentiment together through Bigdata.com, a user is meant to notice a competitor's direction early, before it has been formally announced.